**Session review: four corrections to a `/claude-api build-eval` run**

`/claude-api build-eval` is the `claude-api` skill's workflow for building an eval of a Claude-powered app. The review below compares one session, which evaluated a meeting-notes summarizer, with what the workflow asks of the assistant running it.

**Silence was treated as approval.** The assistant proposed a set of inputs, received no reply on that point, and started building. The workflow always requires two sign-offs, one for the inputs and one for the grading method. Each is a literal pause that ends only with a clear yes from the user. Neither silence nor the assistant's own opinion that the proposal is fine counts.

**The grading agreement was never restated.** The grading method went through five refinements. After several rounds, the final version should be written out in one message and confirmed once more before anything is built on it.

**The questions were poorly packaged.** Six questions were drafted for a single `AskUserQuestion` call, each ending in a hand-written "Other" choice. That tool, which presents decisions as clickable options, takes up to four related questions per call, with two to four options each. It appends a free-text "Other" option automatically, so the hand-written one is redundant. In a headless run, where the tool may be missing, the fallback is one short question at a time.

**Results flooded the chat.** Every case, prompt and score was pasted into the conversation. That detail is meant to be read in `report.html`. The chat message should give the file's path and a one-line headline, and mention one or two cases only when there is a reason to look at those first.